**`max_tokens` under adaptive thinking**

`max_tokens` in a Messages API request has to cover two things when adaptive thinking (`thinking.type` set to `"adaptive"`) is on: the thinking and the answer. A response that runs into the limit ends with a `stop_reason` of `max_tokens`. Two fixes are available. One is to raise `max_tokens`, and the other is to lower the effort level in `output_config.effort`, the setting that controls thinking depth.